# The portfolio audit in the ip-legal plugin

Anthropic's claude-for-legal repository includes an ip-legal plugin whose portfolio skill tracks registrations, renewals and maintenance fees in a register. Mode 5 of that skill, invoked as `/ip-legal:portfolio --audit`, is a broader health check that looks past the current month's deadlines. It has six areas: deadline hygiene, registration gaps, use in commerce (trademarks only), ownership hygiene, expiration horizon and unwatched assets. The result is titled "IP PORTFOLIO AUDIT" and closes with recommended actions, highest priority first.

Deadline hygiene tests three conditions. A deadline in `grace` status is costing a surcharge, although acting now avoids lapse. An asset that is `lapsed` but has not been marked `abandoned` or `cancelled` needs either revival or a status update. When no `next_deadlines` have been computed for an asset, the cause is either missing data or a jurisdiction that the skill does not know.

Use in commerce concerns the §8 trademark declaration, which, according to the skill, requires that the mark be in use. The audit therefore picks out marks that are approaching §8 while flagged `use_in_commerce: false` or uncertain. Such a mark needs a use audit before filing, or an excusable nonuse declaration.

Ownership hygiene examines the `owner` field in two ways. Where an entity register is available, an asset whose owner is not a currently active entity in it is flagged, because an assignment may need to be recorded. The check also surfaces for cleanup any entity that appears under different name strings across assets. The output reports these two findings as follows:

```
OWNERSHIP
  Assets with unrecognised owner strings: [N]
  Owner name inconsistencies: [list]
```